**Worked Example: Reviewing a Vendor Contract with Claude for Legal**

An in-house commercial lawyer receives a vendor agreement and wants a first pass from Claude for Legal, the collection of legal agents and skills in the GitHub repository anthropics/claude-for-legal.

*Choosing the agent.* The repository's named agents are end-to-end workflow agents with job-style names, each started by a single command. Since every agent is named for the workflow it runs, she scans the names. DSAR Responder, Termination Reviewer and Claim Chart Builder do not fit this job, but Vendor Agreement Reviewer does. This follows the README's advice: agents are the most common surface, and a user should begin with those that match her work.

*Running it.* Vendor Agreement Reviewer belongs to the `commercial-legal` plugin. It reviews a vendor MSA against the user's playbook and produces a redline memo. Its command is:

```
/commercial-legal:review
```

*Handling the memo.* The README classes the result as a draft for attorney review. It is not legal advice, it is not a legal conclusion, and it does not stand in for a lawyer. She reviews and verifies it and takes professional responsibility for what she sends. The plugin, per the README, makes her review faster without replacing it.

*Owning the positions.* The README notes that the law in many of the areas covered is unsettled and evolving. Responsibility for the legal positions in her work product rests with her, not with the plugin or Anthropic.

*Adjusting for next time.* To bring the agent closer to her team's practice, she tunes the underlying skill, the practice profile (the `CLAUDE.md` file that every skill reads from) and the connectors.